**The `@claude approvals rerun` comment**

The comment `@claude approvals rerun` reruns Claude Approvals, the GitHub check that reports who still has to approve, on a pull request. After merging the change that deletes `mode: observe` from the policy file, wait five minutes. Then post the comment on each open pull request whose check title starts with **(observe mode)** or **Observe mode ended**. For a pull request from a fork, read the change first and add the latest commit's full SHA to the comment.

```text
@claude approvals rerun
```